**Reference card: four subcommands that Claude API latency work leads to**

`/claude-api latency-optimize` sometimes finds that a neighbouring `/claude-api` subcommand fits the problem. In the entries below, an *eval* is the project's own test of answer quality.

**`cost-optimize`**
- *Trigger:* nobody is waiting on the responses.
- *Role:* together with Batch Processing, it is the better destination for such traffic than latency work.

**`hillclimb`, goal "Cut latency"**
- *Trigger:* the model and the effort level are settled, and the developer wants to work on how the prompt is worded.
- *Role:* it tries alternative wordings against the project's eval.
- *Precondition:* the eval must be runnable. If there is none, that gap is handled first, and `/claude-api build-eval` builds one.

**`preserved-thinking-migration`**
- *Trigger:* a reading of the loop shows code that edits, trims or reorders earlier messages, `system` or `tools` between calls.
- *How developers get here:* either they report that prompt caching isn't working, or they suspect the code of changing earlier turns.
- *When it is not offered:* the loop changes nothing. The workflow then reports exactly that.

**`prompt-audit`**
- *Trigger:* the prompt text itself is the lever, as when someone asks whether it can be shorter or cleaner.
- *Role:* its pattern tables and keep list are the reference for instructions that are dated, repeated or at odds with each other.
- *Limits in latency work:* it is applied read-only and asks nothing. Its billed checks, full report and diff are all skipped.

The handoffs differ in kind. `prompt-audit` runs inside the answer, `hillclimb` and `preserved-thinking-migration` are each offered once and continue in the same session on a yes, and `cost-optimize` is simply pointed to.